Create Bundle, the beta Claude Tag API endpoint at `POST /v1/organizations/claude_tag/bundles`, makes a second Bundle when the same request is sent again. A Bundle is a named set of access that Claude can use in Slack, and two Bundles are allowed to have the same `display_name`, so a matching name does not stop the duplicate. After a timeout or a 5xx error, wait briefly, then list the Bundles before resending the request.